Four hosting options came back from the finance team at a ski-rental business: Amazon Bedrock, Amazon Bedrock (bedrock-runtime), Claude Models on Google Cloud (Google managed), and Microsoft Foundry. The developer has a sizing chatbot built on Messages API requests and a planned inventory agent on Managed Agents, and wants step-by-step timelines of both.

Those timelines come from OpenTelemetry tracing, where a trace is the record of one request and each span is one step in it.

All four options fall in the same group. Each lists OpenTelemetry for the Messages API as available on all models, and none has a Managed Agents entry. The sizing chatbot is therefore traceable on any of them. For the inventory agent, she has to ask finance about the Claude API, Claude Platform on AWS, or Claude Models on Google Cloud (Anthropic managed), where Managed Agents is listed.